"Stateless" describes how the Claude API treats a multi-turn conversation: each request stands alone, and earlier exchanges count only if they are sent again. The application keeps the history and puts all of it, earlier user messages and earlier assistant replies alike, into the `messages` array on every call. There is one exception to resending the full history, which is using a message thread.